**Time-matters instruction and elapsed-time clock: target and evidence**

The time-matters instruction tells Claude that speed counts, and the elapsed-time clock shows it how long the task has run. Together these prompt changes aim at the latency of the typical task as well as the slow tail. Their documented effect was measured with a particular placement in the conversation. An application that places the text differently cannot assume those figures apply to it, and it should check its eval, since pressure to finish can cost quality.